How much of the infrastructure workflow needs rewriting before it runs somewhere other than the original region? Hana, a graduate student setting up a coding agent for her lab, asked this before touching any files.

For Anthropic's archived riv2025-long-horizon-coding-agent-demo repository, the answer is one line. The workflow audit in its LEARNINGS.md found a single hardcoded value in `deploy-infrastructure.yml`, the top-level region, and marked it must-fix:

```yaml
AWS_REGION: us-east-1
```

The recommended replacement reads a GitHub Actions repository variable:

```yaml
AWS_REGION: ${{ vars.AWS_REGION }}
```

Hana then sets `AWS_REGION` as a variable in her repository. The audit reports that the rest of the configuration, such as bucket names and role ARNs, appeared to use `${{ vars.* }}` or `${{ secrets.* }}` correctly, so it lists no other change for this file.